**We opened the network for the Claude Desktop app, so I expected the Claude for Government login to happen inside the app window. Why does the browser matter?**

Sign-in happens in each user's default browser, not in Claude Desktop, so rules for the app alone are not enough. The browser on every device has to reach three destinations:

- the Claude for Government host
- the Claude for Government sign-in service, a separate host that your Anthropic representative provides
- your agency's identity provider

When a user chooses **Sign in with your organization**, the app opens the host's sign-in page in the default browser, which then continues to the sign-in service and on to the identity provider. Allowlist the host and the sign-in service by hostname, over HTTPS on port 443.